**Q: Every snippet I've copied for getting schema-conforming JSON out of Claude names an Opus model. Is it an Opus-only feature?**

No, Sonnet and Haiku models support it too. The feature is structured outputs: you send a JSON schema with the request, and Claude's response follows it. Four Sonnet models are supported, namely `claude-sonnet-5-6`, `claude-sonnet-5-5`, `claude-sonnet-5`, and `claude-sonnet-4-6`. On the Haiku side there are two, `claude-haiku-5-5` and `claude-haiku-4-5-20251001`. In the Anthropic Python SDK, the ID is the `model` argument of `client.messages.parse`, so a call can set `model="claude-sonnet-5-6"` or `model="claude-haiku-5-5"` alongside a Pydantic class in `output_format`. Write the Haiku 4.5 ID in full, including its `20251001` suffix.